**Q: I copied `max_tokens=4096` from a starter example, then bumped my Claude Opus 4.7 agent to `xhigh`. Should that number change as well?**

It should go up a lot. `max_tokens` is the limit on a response's output, while effort (`output_config.effort`) decides how many tokens Claude spends on the work. At `xhigh` or `max` effort, Claude Opus 4.7 needs a large `max_tokens` so that it has space to think and to act across subagents and tool calls.

A reasonable default is to start at 64k tokens and tune from there based on what your agent actually uses. Treat 64k as a starting value, not a requirement. Keep in mind that `xhigh` already uses meaningfully more tokens than `high` on Claude Opus 4.7.